Several employees at a software firm have asked Greg, the IT administrator, to let them make charts by asking Claude questions about the company's warehouse. He has clicked through settings pages without finding the control.

The employees want Claude Data, formerly called Claude Dashboards, which builds dashboards, data stories, short videos, and written summaries from connected data. On Team and Enterprise plans, Owners and Primary Owners manage it for the organization. Greg, an Owner, goes to **Organization settings > Artifacts** at claude.ai/admin-settings/artifacts and looks under **Templates**.

What he finds there depends on the plan. Team plans have Claude Data on by default. Enterprise plans get it on by default on November 20, 2026, unless an owner has already saved a setting. The beta features, certified queries and live sharing, are set separately under **Data** on the same page.